# Code review: a Python consumer of Compliance API activities

This pull request summarizes entries from `GET /v1/compliance/activities`. The helper under review describes `claude_user_seat_tier_updated`, the activity for a change in an organization member's seat tier.

```python
def describe_seat_change(previous_seat_tier, current_seat_tier):
    return f"{previous_seat_tier.upper()} -> {current_seat_tier.upper()}"
```

**Comment 1: both values can be null.** A null `previous_seat_tier` says the member had no seat before, and a null `current_seat_tier` says the seat was removed. The helper crashes on either. Suggested fix:

```python
def describe_seat_change(previous_seat_tier, current_seat_tier):
    if previous_seat_tier is None:
        return f"seat assigned: {current_seat_tier}"
    if current_seat_tier is None:
        return f"seat removed (was {previous_seat_tier})"
    return f"{previous_seat_tier} -> {current_seat_tier}"
```

**Comment 2: settings values may be missing.** The description says `claude_user_settings_updated` entries will print old and new values. For `mcp_tools_enabled`, `previous_value` and `current_value` can be null or absent altogether, and they are always null when `organization_id` is null. Handle both the null and the missing key.

**Comment 3: the role label is too narrow.** The summary calls `claude_user_role_updated` "role changed". That type also covers a user being added to the organization or removed from it.

**Comment 4: survey totals will run high.** Counting `claude_survey_response_submitted` entries overstates responses, since a retried submission can be recorded more than once. The planned answers column cannot be filled either, because the activity omits the response content.

**Comment 5: artifact deletion is neither unique nor always final.** One published artifact can have several `claude_published_artifact_deleted` activities, for example after a retried deletion. The deleter may be the creator, an organization admin, the Compliance API or Anthropic. If Anthropic later makes an artifact it had unpublished available again, `claude_published_artifact_restored` reverses any deletion activity recorded for it.